**Preparing for a donor meeting with Claude**

Before meeting a donor, reviewing a relationship or confirming contact details, a fundraiser needs the donor's record from Raiser's Edge NXT. Asking Claude to show Jane Smith's profile along with her contact information and recent donations brings up that record. The detail available covers how to contact the donor, the donor's affiliations and the history of their giving. These donor records are called constituent profiles, and Claude gets them through the Blackbaud connector.